A comics translation app overlays new dialogue on speech bubbles and renders pages at any size, so it wants positions as proportions of the page. Asking Claude for normalized values works poorly. Request pixel coordinates through the Claude API and normalize them in code.

Those pixels refer to the resized image Claude processed. This Python pattern takes the uploaded image's dimensions, recovers the resized ones, and returns values in [0, 1]:

```python
import math

def resized_size(width, height, max_edge=1568, max_tokens=1568):
    def fits(w, h):
        cols, rows = math.ceil(w / 28), math.ceil(h / 28)
        return cols * 28 <= max_edge and rows * 28 <= max_edge and cols * rows <= max_tokens

    if fits(width, height):
        return (width, height)
    if height > width:
        resized_h, resized_w = resized_size(height, width, max_edge, max_tokens)
        return (resized_w, resized_h)
    aspect_ratio = width / height
    lo, hi = 1, width
    while lo + 1 < hi:
        mid = (lo + hi) // 2
        if fits(mid, max(round(mid / aspect_ratio), 1)):
            lo = mid
        else:
            hi = mid
    return (lo, max(round(lo / aspect_ratio), 1))

def to_relative_coordinates(x, y, original_width, original_height,
                            max_edge=1568, max_tokens=1568):
    resized_w, resized_h = resized_size(
        original_width, original_height, max_edge, max_tokens
    )
    return (x / resized_w, y / resized_h)
```

The defaults match standard-tier models. For high-resolution-tier models pass `max_edge=2576` and `max_tokens=4784`, or every point shifts silently. PDF uploads are not covered.